The multimodal crop tool recipe, found at https://platform.claude.com/cookbook/multimodal-crop-tool, gives developers a working definition of an image-cropping tool. Such a tool returns a chosen region of an image, cropped and enlarged. It is useful for Claude Fable 5.1, which works best on complex visual inputs like dense charts when it can analyze, crop, and visually verify iteratively, and it helps even when no container is available.